Sandbox settings in Claude Code were tightened in version 2.1.285 (September 29, 2026) so that project settings lost the power to undo certain restrictions. Project settings cannot widen or turn off a sandbox that an admin requires, cannot replace the proxy behind a managed deny list, cannot extend a strict allowlist, and cannot reopen read-denies set in managed settings.